An IT manager at a climate institute tested the same cleanup command on two Windows laptops, each storing projects on a second drive. One lost the projects immediately; the other lost its profile folder and kept the projects.

The laptops ran different versions of the now-closed Claude Science desktop app, and `claude-science uninstall --purge` behaves differently by version:

- **Version 0.1.73 and later** delete the default data folder (`%USERPROFILE%\.claude-science\`) with everything in it, and keep a data directory located outside it.
- **Version 0.1.72 and earlier** delete the data directory wherever it is, without asking to confirm, and keep the default data folder if the data directory is outside it.

The deletion is permanent in both cases. She should check each laptop's version first and omit `--purge` unless members' work is meant to go.